**`agent_id` on task hook events**

`agent_id` is one of the common input fields that Claude Code passes to hooks. On a `TaskCreated` event, it identifies the subagent or in-process teammate that is creating the task. On a `TaskCompleted` event, it identifies the subagent or in-process teammate that is completing it. This use of the field requires Claude Code v2.1.290 or later, and the field may be absent, so a handler should cope when it is not there.